`message.usage.cache_read_input_tokens` is the response field, in the beta Rust SDK for the Claude API, that reports how many tokens were read from the prompt cache. It sits on the `usage` value of the message returned by `client.messages().create(...)`, and it can be printed with the `{:?}` debug format after a request that uses cache control.

```rust
let message = client.messages().create(params).await?;
println!("Read from cache: {:?}", message.usage.cache_read_input_tokens);
```